**My test passes a junk token to the vault API and expects a rejection. It gets accepted. Bug?**

That is the intended behavior. Vaults in Claude Managed Agents (beta) store third-party credentials exactly as you provide them, and nothing validates the value until session runtime. A made-up token therefore saves just like a working one.

The failure appears later, while a session that references the vault is running: an invalid credential surfaces as an authentication error or a downstream error. That error is emitted, but it does not block the session, which continues running. Rewrite the test to look for the emitted error during a session, and don't expect either a failed create call or a halted session to reveal the bad token.